**Is there a Claude plugin that can turn out social media content and also publish it, or would I still have to upload everything by hand?**

The Orshot plugin, listed in the Claude marketplace, covers both the making and the publishing. According to its listing, it produces five kinds of output from Orshot templates: videos, social posts, carousels, ads and PDFs. Once a piece is made, the plugin can post it or schedule it. The templates come from Orshot, so each video, carousel or ad starts from an Orshot template. To design, render and post, the plugin's skills need the Orshot connector (https://mcp.orshot.com/mcp) to be added and signed in.